**Writing a feature matrix: what goes in the data-handling columns for `search_result` blocks?**

*My table has one column for zero data retention and one for HIPAA. What do I put in each for Claude's search results?*

Enter "eligible" in both columns and add a footnote to the first. Search results are the `search_result` content blocks that let Claude cite your own content by the source and title you supply. The feature is eligible for HIPAA readiness, and it is eligible for zero data retention too. The footnote is needed because restrictions on zero data retention apply to Covered Models, so an unqualified "yes" in that cell would overstate the status. The HIPAA entry carries no such note. Both statuses name `/v1/messages` with a `search_results` source as the applicable endpoint.